**Opening a Zoom App in the client after web OAuth**

After web-based OAuth, the user still has to be taken to the app inside the Zoom client. A Zoom App does this by requesting a URL with its access token, sent as `Authorization: Bearer`, and a body whose `action` is an empty string, then redirecting to the `deeplink` field of the reply:

```javascript
const deeplink = await axios.post('https://api.zoom.us/v2/zoomapp/deeplink',
  { action: '' },
  { headers: { 'Authorization': `Bearer ${access_token}` } }
);

res.redirect(deeplink.data.deeplink);
```

Deep linking is the name that the partner-built Zoom plugin's Zoom Apps SDK OAuth reference gives this step.